To let a reviewer read each scenario's assumptions as a cohesive set, a discounted cash flow (DCF) model should give the Bear, Base and Bull cases their own blocks, with projection years running left to right:

```csv
BEAR CASE ASSUMPTIONS (section header - merge across columns A:G)
Assumption,FY1,FY2,FY3,FY4,FY5
Revenue Growth (%),X%,X%,X%,X%,X%
```

The alternative, a single row per assumption with Bear, Base and Bull as columns, obscures the progression across years inside a scenario. Anthropic's dcf-model skill, in the anthropics/financial-services GitHub repository, directs Claude to use the block layout and lists the other as a mistake.